**Identifier reference: self-hosted sandboxes and permission policies in Claude Managed Agents**

Developers reading a Claude Managed Agents codebase meet names from several features side by side. This reference sorts them by the feature that they belong to.

**Self-hosted sandbox setup**
- `config: {type: self_hosted}` is the configuration that self-hosted sandboxes use.
- `ANTHROPIC_ENVIRONMENT_KEY` is used with self-hosted sandboxes. In this mode the customer owns key custody, along with hardening, egress and trust boundaries.

**Self-hosted sandbox workers**
- `EnvironmentWorker.run` and `handle_item`
- `environments.work.poller`, which goes with `drain`
- `beta_agent_toolset`
- `ant beta:worker poll` and `ant beta:worker run`, two commands of the `ant` CLI
- Webhook-driven wake, which is a mechanism rather than an identifier

**Memory stores in a self-hosted sandbox**
- `ANTHROPIC_WORK_SECRET`
- `memory_sync_interval` and `memory_sync_deletions`, both of which are settings

**Permission policies**
- `always_allow`, `always_ask` and `auto` are the three policy types. The `auto` type has three possible outcomes.
- Policies support per-tool config, so they can be configured tool by tool.
- `evaluated_permission` and `evaluation` are fields carried on events.

Two pairs are easy to mix up. `ANTHROPIC_ENVIRONMENT_KEY` and `ANTHROPIC_WORK_SECRET` share a prefix, but the first belongs to self-hosted sandbox setup and the second comes up with memory stores in those sandboxes. Likewise, `auto` names a policy type, while `evaluated_permission` and `evaluation` are event fields and are not policy types.